Which answer is "correct" on a bar practice question depends on which law governs it. Topics such as California professional responsibility, California Evidence, community property, the Louisiana civil code and the NY Law Exam are answered under the student's own jurisdiction's rule. MBE-style, federal courts, FRE, FRCP, constitutional and common-law core questions are answered under the Uniform Bar Exam or majority rule. Claude is told to sort each question this way, and to say which applies, by `bar-prep-questions`, a Law Student plugin skill in Anthropic's claude-for-legal repository.